Whether an OpenShell policy proposal is `pending`, `approved` or `rejected` at this moment can be read from its `status` field. Alongside it come the gateway prover's verdict in `validation_result`, which is sometimes empty, and the reviewer's free-form note in `rejection_reason`, which is present only after a rejection. NVIDIA's Policy Advisor guide (v0.1.2) lists the endpoint on `http://policy.local` that reports all three:

```
GET /v1/proposals/{chunk_id}
```